**Is there a way to make Claude Code stop flickering in my terminal and have the fix stick between sessions?**

Switch to the fullscreen renderer by running `/tui fullscreen`. That command saves the choice for you in the `tui` setting, which selects Claude Code's terminal UI renderer. It has two values. `"fullscreen"` is the flicker-free alt-screen renderer with virtualized scrollback, and `"default"` is the classic main-screen renderer, which you return to with `/tui default`. You can also write the key by hand in a user, project, local or managed settings file:

```json
{
  "tui": "fullscreen"
}
```

Leaving `tui` unset means Claude Code chooses the renderer itself. One exception applies: under tmux `-CC` or over SSH to Windows, the classic renderer stays unless you set `CLAUDE_CODE_NO_FLICKER=1`.